An application may hold more than one OpenTelemetry tracer provider and want a given Anthropic Python SDK client to trace its Claude API calls through a particular one. The chosen provider object is handed to that client at construction. It goes in the dict passed as `open_telemetry`, under the key `tracer_provider`.

```python
from anthropic import Anthropic
from opentelemetry.sdk.trace import TracerProvider
from opentelemetry.sdk.trace.export import ConsoleSpanExporter, SimpleSpanProcessor

claude_provider = TracerProvider()
claude_provider.add_span_processor(SimpleSpanProcessor(ConsoleSpanExporter()))

client = Anthropic(open_telemetry={"tracer_provider": claude_provider})
message = client.messages.create(
    model="claude-opus-5-6",
    max_tokens=1024,
    messages=[{"role": "user", "content": "Hello, Claude"}],
)
```